Olu leads a frontend team and wants to hand out a few two-step Claude Code shortcuts beginning with Ctrl+X. He needs to know which second keys the chat input already uses, and his teammates run different versions.

Such sequences are chords in Claude Code keybindings, configured in `~/.claude/keybindings.json`. In the `Chat` context, the main chat input area, the default chords on the `ctrl+x` prefix are:

- `ctrl+x ctrl+k`, `ctrl+x ctrl+e`, `ctrl+x enter`
- `ctrl+x ctrl+a`, `ctrl+x ctrl+s`, `ctrl+x tab`
- `ctrl+x ctrl+=`, `ctrl+x ctrl+-`, `ctrl+x ctrl+_`
- `ctrl+x =`, `ctrl+x -`

Four of the eleven depend on the version. `ctrl+x enter` requires v2.1.247 or later, `ctrl+x ctrl+a` and `ctrl+x tab` require v2.1.260 or later, and `ctrl+x ctrl+s` requires v2.1.275 or later. Olu picks second keys outside this list and also checks the `ctrl+x` chords that other contexts define.